# Prompt caching in Claude Code: the basic mechanism

A Claude Code session feels like one continuous exchange, but each message you send produces a separate API request. Nothing carries over inside the model from one request to the next. To answer, it reads the whole context again: the system prompt, your project context, all earlier messages and tool results, and the message you just typed.

Prompt caching keeps that repetition from being slow and costly. With no cache, the API would reprocess the full history on every turn. With the cache, the API reuses work it has already done, charges the cached token rate for re-reading that content, and gives full processing only to what changed. Claude Code is faster and more cost-efficient as a result.

The cache operates on the *prefix*, meaning the start of a request. The API compares the prefix with content it processed recently. In an ordinary turn, the previous request in its entirety forms the prefix, and the latest exchange is the only new material. Matching is exact. One change at any point in the prefix forces everything after that point to be recomputed, and individual files or segments are not cached separately.

Because an early change costs more than a late one, Claude Code puts stable content at the front of each request. The order is:

1. **System prompt**: core instructions and tool definitions.
2. **Project context**: CLAUDE.md, auto memory and unscoped rules.
3. **Conversation**: your messages, Claude's responses and tool results.

The content that grows constantly sits last, where new material extends the request without disturbing what precedes it.